At a weather-data service, the machines meant for connectivity software carry a Kubernetes taint, a mark that keeps pods off unless they tolerate it. The team deploys with `kubectl apply` and wants the pods linking Claude to its forecast server to run on those machines and nowhere else.

The Helm chart of the Claude Enterprise MCP tunnel stack has two values for this case. `tolerations` handles the tainted nodes, and `nodeSelector` keeps the pods on them. To read these and every other chart value, the engineer runs `helm show values` with the address used to install the chart:

```bash
helm show values <chart-address>
```

Deploying with `kubectl apply` doesn't call for a different procedure. Such installs, like those on Argo CD, follow the Helm instructions except where an instruction names their tool. Neither key may appear twice in `values.yaml`, because Helm would silently keep only the last block.